**Connectors Directory listing and trusted link destinations**

Publication in the Connectors Directory is what lets a Claude connector declare trusted link destinations. A `ui/open-link` request from that connector's MCP App to a declared destination can open immediately, without the **Open external link** confirmation modal, as long as it follows a real user gesture. Custom connectors and locally configured servers have no way to declare such an allowlist.